Two file-editing tools can do identical work and still differ in how well Claude uses them. One has a schema that a developer invented; the other is Anthropic's `text_editor`. Claude handles the second more reliably and with more graceful error recovery, since it was optimized on thousands of successful trajectories that use that exact signature. The same holds on the Claude API for `memory`, `bash`, `computer` and `browser`. Such schemas are described as trained-in, and a custom equivalent lacks that advantage.